**Q: Is Sendcloud available for Claude, and what is it exactly?**

Yes. Sendcloud has a listing in the Claude marketplace on claude.com, at claude.com/marketplace/plugins/sendcloud-mcp, with an "Add to Claude" button. Its tagline reads "Manage your shipping without leaving the chat." The listing presents Sendcloud as a shipping platform and describes it as "Europe's leading shipping platform, trusted by 30,000+ merchants." That ranking and merchant count are the listing's own description of the company. The plugin's purpose is to connect a merchant's Sendcloud account to Claude, so that shipping work can be handled through requests in a conversation.